**Go/no-go by organization type in grant-rfp-writer**

In the grant-rfp-writer skill from Anthropic's Small Business plugin, the go/no-go, meaning the decision whether to pursue an opportunity, differs sharply between nonprofits and contractors. A nonprofit's hard stops are usually eligibility and geography. A contractor's are usually past performance thresholds and bonding. The skill says to build the organization profile knowing which type the organization is, because that determines which checks kill a bid fastest.